**I assumed a vault credential maps to exactly one access token that everybody uses. True for workload authorization grants?**

Not for `wag` credentials in Claude Managed Agents (beta, by request). The unit is the pair of agent and credential: every agent has its own access token for each credential it uses. Two agents on one credential hold two tokens, and one agent on two credentials also holds two.

Sessions don't multiply the count. All sessions of a single agent that use the credential share the same token, whether there are two sessions or fifty.

Two cases borrow a token: an inline agent and an outcome evaluation both use the token of the session's agent. On the MCP server, their calls therefore arrive with the same token as that agent's.